**Must I call `Accumulate` with the streaming tool runner too?**

*For plain Claude API streams in Go I build the result with `message.Accumulate`. I assume the streaming tool runner needs the same bookkeeping if I want its closing message?*

It doesn't. The Go SDK's streaming tool runner (beta) builds each message for you. Let the `runner.AllStreaming(ctx)` loop finish, then call `runner.LastMessage()` to retrieve the last message:

```go
runner := client.Beta.Messages.NewToolRunnerStreaming(tools, anthropic.BetaToolRunnerParams{BetaMessageNewParams: params, MaxIterations: 5})
for events, err := range runner.AllStreaming(ctx) {
    if err != nil { log.Fatal(err) }
    for event, err := range events {
        if err != nil { log.Fatal(err) }
        fmt.Print(event.Delta.Text)
    }
}
message := runner.LastMessage()
```

`message.Accumulate` is for streams from `client.Messages.NewStreaming`, which have no `GetFinalMessage()` method. With the runner, `LastMessage()` goes after the outer loop.